**Briefing: reported results from CircleCI's use of Claude**

**Company.** CircleCI is a medium-sized North American software company. Teams at Okta, Hinge and Hugging Face use its CI/CD platform, which handles billions of jobs annually.

**What it built.** Chunk is an autonomous AI agent, built with Claude, that identifies CI/CD-related maintenance issues and resolves them with little human involvement.

**Figures.** All numbers come from Anthropic's case study of CircleCI and reflect the time it was written.

| Area | Reported result |
|---|---|
| Average test run time for customers using Smarter Testing | 75% reduction |
| Time-to-feedback with Smarter Testing | cut by 75% on average and by up to 97% |
| Chunk tasks triggered automatically at the point of failure | more than 4 in 5 |
| Rate of Chunk tasks converted into completed pull requests | more than doubled since launch |
| CircleCI engineering team using Claude Code | 90% |
| Daily Claude Code usage | 9x jump since structured adoption began |

**Reading the figures.** Smarter Testing is CircleCI's name for predictive test selection, which runs only the tests that are new or impacted. The 75% reduction applies to customers who use that feature, and 97% is the upper end rather than the average. The automatically triggered tasks begin without a human needing to step in. The case study interprets the higher conversion rate as Chunk getting better at knowing when it has enough confidence to propose a fix. The two Claude Code figures describe CircleCI's own engineers, not its customers.